# Pairing session: files into and out of a running agent session

Two developers are extending a Go service that uses Claude Managed Agents through the Anthropic Go SDK.

**Ines:** The user uploads a second CSV while the session is open. I assumed that `Resources` on `client.Beta.Sessions.New` was our only chance to supply files.

**Tomas:** An existing session can be changed through `client.Beta.Sessions.Resources`. It has three operations: `Add` attaches a further file, `List` shows the attachments, and `Delete` detaches one. With the upload result in `file`, we write this:

```go
resource, err := client.Beta.Sessions.Resources.Add(ctx, session.ID, anthropic.BetaSessionResourceAddParams{
    BetaManagedAgentsFileResourceParams: anthropic.BetaManagedAgentsFileResourceParams{
        FileID: file.ID,
    },
})
```

**Ines:** Should I keep `resource`?

**Tomas:** Keep its ID, which has the form `sesrsc_01ABC...`. Detaching needs it.

**Ines:** So `Delete(ctx, session.ID, ...)`, matching `Add`?

**Tomas:** That is the easy mistake. `Add` and `List` take the session ID as the positional argument. `Delete` takes the resource ID there, and the session travels in the params:

```go
_, err = client.Beta.Sessions.Resources.Delete(ctx, resource.ID, anthropic.BetaSessionResourceDeleteParams{
    SessionID: session.ID,
})
```

**Ines:** And the other direction, getting a file's contents out of the session?

**Tomas:** We find the file `f` in the session-scoped listing under `client.Beta.Files`. Provided that `f.Downloadable` is true, we fetch it through `client.Files`, without `Beta` in the path. If that field is false, the download fails with a 400.

```go
resp, err := client.Files.Download(ctx, f.ID, anthropic.FileDownloadParams{})
if err != nil {
    panic(err)
}
data, err := io.ReadAll(resp.Body)
resp.Body.Close()
if err != nil {
    panic(err)
}
```

**Ines:** Then `data` holds the bytes, and the body is closed right after the read.